# Design note: the element reference map in a browser use executor

**Context.** With the browser use tool (`browser_toolset_20260801`), the application runs the browser and answers each member call. Output from `read_page` and `find` tags each element with a reference:

```text
link "Getting started" [ref_2]
textbox "Search docs" [ref_3]
```

A supported model such as `claude-opus-5-6` sends a reference back either as a `{"type": "ref", "ref": "ref_2"}` target or as the `ref` parameter of `read_page`, which reads that element's subtree. References are the preferred way to target elements when the accessibility tree is usable. They hold up through reflows and layout shifts that break pixel coordinates, and they reach controls that a pointer struggles to click. What the executor returns, along with the prompt, steers the model between references and coordinates.

**Ownership.** The executor assigns every reference. It stores what each one points to, whether an accessibility-node ID, a stored selector or an equivalent handle, and it acts on that node when the reference returns.

**Scope.** The map is kept per tab, because a reference belongs to the tab that produced it. It remains valid until that tab navigates or its DOM changes materially.

**Stable numbering.** References already issued for a tab aren't renumbered until the tab navigates. Restarting the count on each read is rejected as a design, because the model may still hold `ref_3`, and renumbering would invalidate it without any signal.

**Lookup failures.** The API has no way to tell that a reference is stale or unknown, so detection falls to the executor. A failed lookup produces an error result with text such as:

```text
Error: ref_3 is stale or not found on the current page. Re-read the page to get fresh references.
```

The model responds by reading the page again.